**List Review Notices (Claude API, beta Compliance API)**

List Review Notices is the endpoint `GET /v1/compliance/review/notices` in the beta Compliance API of the Claude API. It lists the notices that Anthropic has sent to the organizations the calling API key can reach. Results come back newest first unless the request asks for another order. Each notice has a `case_ids` field that names the cases it concerns, and the endpoint returns a notice only if the API key can read every case in that field.